A small architecture firm on a Claude Team plan has a drafter who runs out of her seat's included usage partway through a deadline afternoon. She stops, waits for the reset, and loses hours. The firm wants her to be able to carry on.

Usage credits solve this. On Team plans and seat-based Enterprise plans, they let members on Standard or Premium seats continue with Claude, Claude Cowork and Claude Code once the usage included with their seat is used up, so reaching the limit no longer blocks them. The drafter cannot switch this on herself. An Owner or Primary Owner of the organization has to enable usage credits and purchase them, so her next step is to ask whoever holds that role at the firm.